A night shift lead hands over the exports, which contain nothing about diagnosed machine failures. She expects the morning report to tell the meeting that the floor had a clean night for safety.

The `daily-production-report` skill, part of Anthropic's Claude for Manufacturing plugin, does not allow that reading, because having no diagnosis records at all is not a clear safety status. When the data drop holds no records from the `breakdown-diagnosis` skill, Claude is told to write this line once, after the lockout lines:

*"Safety status: not assessed (no breakdown diagnosis records in this drop)"*

The wording "no safety issues" is never used. The same caution covers other blank files in her handover: the skill says never to read an empty maintenance or quality export as nothing open.